An incoming alert can be split among several agents. One agent receives it and hands work to three specialists, which have separate context windows but share a file system. After they report their findings, the first agent, called the coordinator, merges everything into one incident summary. Claude Managed Agents names this pattern of coordinators delegating to specialists multi-agent coordination.